An interactive-fiction engine is comparing Claude model families on the same story prompts, and its benchmark script records each prompt's size before a run. The script's allowlist covers only Opus and Sonnet, so Fable, Mythos and Haiku rows come out blank.

The allowlist can grow, because token counting (`messages/count_tokens` on the Claude API) supports models in those three families:

* Fable: `claude-fable-5-2`, `claude-fable-5-1` and `claude-fable-5`
* Mythos: `claude-mythos-5-2`, `claude-mythos-5-1`, `claude-mythos-5` and `claude-mythos-preview`
* Haiku: `claude-haiku-5-5` and `claude-haiku-4-5-20251001`

Each prompt should be counted against the model that will run it, by setting `model` to that ID. Claude Mythos Preview and Claude 4.7 and later models use a newer tokenizer than earlier models, and it yields approximately 30 percent more tokens for the same text, with the exact increase varying by content and workload shape. A size measured on one model therefore shouldn't be copied to every row.